A mobile developer named Aiko has decided to bundle her personal Claude Code setup so that her studio can use it. She has two skills, an agent, some hook configuration and an MCP server definition, and she is unsure where each belongs in the bundle.

The bundle is a Claude Code plugin, and everything moves under the plugin's own directory, known as the plugin root:

```text
my-plugin/
  skills/
  agents/
  hooks/hooks.json
  .mcp.json
```

Her skills go in `skills/` and her agent in `agents/`. The hook configuration lives in `hooks/hooks.json`, and the MCP server definition goes in `.mcp.json` at the plugin root. Aiko should also expect the names to change with the move: skills and agents in a plugin take the plugin's name as a prefix, as in `/my-plugin:hello`.